**Q: Once the plan is approved, how does design-space-explore build each variant?**

It works through the confirmed parameter sets one variant at a time. The design-space-explore skill in Anthropic's Claude for Manufacturing plugin follows the sequence laid out in `adapt-prior-model.md`:

1. Open the base model read-only.
2. Save it as the variant's new document, or as its named configuration.
3. Apply the parameter set.
4. Verify the result.
5. Confirm that the base model did not move.

The base here means the engineer's original CAD model, from which every variant is derived. Saving the new document or configuration comes before any parameter is applied, and the check on the base closes the sequence for each variant.